**Can my linked customer pay for code execution?**

*So here's my situation. Our app uses Claude Platform linked billing (beta), so customers' Claude organizations pay for their requests. I assumed that covered everything, but a request using code execution came back as `400 invalid_request_error`. Is that expected?*

Yes, if the request used billable code execution features. The Claude API refuses a request that both bills a linked customer and uses those features, answering with `400 invalid_request_error` and no error code. Send it as your app's operator service account, the service account that operates your OAuth app, billed to you. That fix isn't open to an organization that Anthropic has limited to billing customers, because such an organization can't pay for requests itself.